**`ANTHROPIC_DEFAULT_SONNET_MODEL` on Microsoft Foundry**

`ANTHROPIC_DEFAULT_SONNET_MODEL` is an environment variable that Microsoft Foundry users of Claude Code can set to a model they have already deployed. It was one of two options given when version 2.1.354, released December 21, 2026, changed the default model on Microsoft Foundry to Claude Sonnet 5.6. The other option was to deploy the new default itself, `claude-sonnet-5-6`.